**Getting a Valibot-shaped object back from Claude in TypeScript**

Suppose you want Claude to return an object whose `primes` field is an array of numbers, and the shape is written in Valibot. With the Anthropic TypeScript SDK this takes three steps, using the SDK's beta Standard Schema support. First, pass the Valibot object through `toStandardJsonSchema` from `@valibot/to-json-schema`. Next, hand the result to `betaStandardSchemaOutputFormat` inside `output_config.format` of a `client.beta.messages.parse()` request. Finally, read `message.parsed_output?.primes`.

```ts
import Anthropic from '@anthropic-ai/sdk';
import { betaStandardSchemaOutputFormat } from '@anthropic-ai/sdk/helpers/beta/standard-schema';
import { toStandardJsonSchema } from '@valibot/to-json-schema';
import * as v from 'valibot';

const NumbersResponse = toStandardJsonSchema(
  v.object({
    primes: v.array(v.number()),
  }),
);

const client = new Anthropic();
const message = await client.beta.messages.parse({
  model: 'claude-sonnet-5-6',
  max_tokens: 1024,
  messages: [{ role: 'user', content: 'What are the first 3 prime numbers?' }],
  output_config: {
    format: betaStandardSchemaOutputFormat(NumbersResponse),
  },
});

const primes = message.parsed_output?.primes;
```